After installing a few add-ons for Claude Code, Oleg noticed that a helper program had written a log file to a folder where Claude's shell commands could not write. He runs a small game studio's build machine and had Bash sandboxing on the whole time.

Bash sandboxing limits the shell commands Claude runs and the programs those commands start. Programs configured in Claude Code are a separate matter: they can run with the same access Oleg has on his computer. Examples are command hooks, local MCP servers, plugin LSP servers and monitors, mods, his status line command, and his `apiKeyHelper` script.

So Oleg treats each of these as software running with his own access. To limit what runs outside the sandbox, he can run Claude Code (local mode) in a container or virtual machine with a network allowlist.